The clinical-trial-protocol skill in Anthropic's `anthropics/life-sciences` repository lays out three kinds of monitoring visit. A site initiation visit takes place before the first participant is enrolled. Periodic visits follow at a frequency based on risk and enrollment rate: monthly or quarterly for high-risk studies, quarterly or semi-annually for moderate-risk studies, and semi-annually or annually for low-risk studies. A close-out visit comes after the last participant completes the study.